**Comparison: Junie and Claude Agent in JetBrains IDEs**

JetBrains, whose IDEs include IntelliJ IDEA and PyCharm and serve 15+ million developers worldwide, offers two coding agents under one subscription. The details below come from Anthropic's customer case study on the company.

| | Junie | Claude Agent |
|---|---|---|
| Relationship to JetBrains | First-party coding agent | First third-party coding agent available directly inside the IDE |
| Underlying technology | Powered by Claude | Built on Anthropic's Claude Agent SDK, the technology that also powers Claude Code |
| Place in the story | Launched in April 2025; JetBrains then saw strong demand for an open AI ecosystem | Integrated after that demand appeared |
| Subscription | JetBrains AI subscription | JetBrains AI subscription, at no extra cost |

Because both agents fall under the unified JetBrains AI subscription, a developer can choose which one to use for their work. Claude Agent calls for no additional plugin and no additional subscription.

Offering two agents reflects a deliberate view. JetBrains' approach acknowledges that different developers have different preferences and that different tasks may call for different AI capabilities, so the company supports multiple agents within a consistent interface. The pairing also matches a philosophy that the case study attributes to JetBrains: use the best innovations, whether developed internally or with Anthropic, so that developers have best-in-class tools and the power of choice.